**Q: I'd like to pass a couple of options to the script that generates headers for our managed MCP server in Claude Desktop on 3P. Could I hand it the API secret that way too?**

Options yes, secrets no. The `headersHelperArgs` key on the server's `managedMcpServers` entry takes a list, and Claude Desktop passes those items to the headers helper (the executable named in `headersHelper`) in order, one argument per item. There is no default list.

Keep secrets out of it, because the arguments show up in the app log and other processes on the device can see them. Plan for older installs as well: an app version that doesn't read `headersHelperArgs` still runs the helper, but with no arguments at all.